Dictation lets a user speak to Claude instead of typing, with the speech turned into text in the message box. Claude Academy's AI Fluency for Scientists (beta) course names two situations that suit it. One is wanting to get thoughts out of one's head as quickly as possible. The other is wanting to process one's thinking out loud, as a person might with a colleague.